# Worked example: extending Claude Tag from one workspace to a whole Enterprise Grid

A company runs Slack Enterprise Grid with three workspaces: Engineering, Sales and Support. Engineering installed the Claude app on its own and is already paired, meaning it is linked to the company's Claude organization so `@Claude` runs there. The company now wants all three covered.

**Slack side.** Priya, a Slack Org Admin, has two jobs: install the app once for the entire Slack organization, then add it to each workspace where people will use Claude. She leaves Engineering's installation alone and picks **Install to entire organization** anyway, because uninstalling the app from Engineering would delete that workspace's Claude data.

**Getting the code.** Priya posts this in a Sales channel, with no other text:

```
@Claude connect
```

Claude's reply holds two codes. The one starting `workspace_` would pair Sales only. The one starting `enterprise_` pairs each workspace not yet paired on its own, which here means Sales and Support.

**Claude side.** Marcus, an Owner in the Claude organization, pairs the Grid with the single `enterprise_` code. Setup is finished, so he doesn't use the setup page's **Paste the pairing code** field. He opens the **Slack** page instead. Since Engineering belongs to a Grid that isn't paired yet, **Connected workspaces** shows an **Enterprise Grid** row with the status **Not connected**. He clicks **Connect** on it, which opens the same dialog as **Connect new**, and pastes the code.

**Outcome.** Marcus kept Engineering connected throughout, so it stays paired with its Claude data intact. The Grid now appears in the list with **Enterprise Grid** and **Active** in the **Status** column.